**Found a key starting with `sk-ant-admin` in our secrets store. What is it, how is it sent, and can I make my own?**

That prefix marks a Console Admin API key, one of the credentials for the Claude Admin API, which manages an organization's members, workspaces, invites, and API keys programmatically. Such keys begin with `sk-ant-admin...`.

You have a choice of two headers when you send it: put it in `x-api-key`, or use `authorization: Bearer`. The Admin API accepts the key in either place.

Whether you can create one depends on your role. Provisioning a Console Admin API key is restricted to organization members who hold the admin role. If you have another role, such as `developer`, you can't provision one yourself.